**Q: Claude Code is halfway through doing the wrong thing. How do I interrupt without losing the work?**

Press `Esc`. In Claude Code, that key stops Claude's current turn and keeps everything up to that point, so you can type a new instruction and send it in a different direction.

Background subagents are handled differently. Subagents are the helper agents that Claude delegates work to, and the ones it starts run in the background by default so your main conversation keeps moving. To stop those in the terminal, use their own stop shortcut. `Esc` is the control for the turn Claude is taking in your conversation.